# Questions and Answers: Voice Mode Tasks in Claude

**When did Anthropic announce that Claude could take tasks in voice mode?**
The Claude changelog entry "Give Claude tasks in voice mode" is dated December 11, 2026. It introduced the capability as a beta. Voice mode is Claude's spoken way of conversing, and a task here means work such as making or updating a document, presentation or spreadsheet.

**How does someone begin a task?**
Two actions are involved. The user starts voice mode in a chat and then says what they need.

**How does the user learn what Claude produced?**
According to Anthropic's changelog, Claude "tells you about the results during the conversation." The user hears about the outcome as part of the ongoing exchange.

**Where does the finished work end up?**
It is opened in the same chat. Someone who asked aloud for a presentation, for instance, would open that presentation in the chat where the voice conversation took place.

**Is this only for phones?**
No. Claude for iOS and Android supports the beta, and so do Claude Desktop and the web.

**Can it be used through CarPlay?**
Yes. CarPlay is named alongside the mobile apps, Claude Desktop and the web as a place where giving Claude tasks in voice mode is available in beta.